Hearing Claude answer out loud after you speak to it, back and forth like a conversation, is what voice mode provides in the Claude apps. Someone who only wants to skip the keyboard while composing a prompt needs something narrower, a speech-to-text conversion that writes the spoken words out. That narrower feature is called dictation.